**Minimum viable flagging rules for plugin review? Security wants a short list.**

For an inventory built on the Claude Enterprise Plugins API, flag a plugin when any of these holds:

- `reach` is `remote`, as with a declared MCP server or CLI.
- `content_scan.assessment` is `fail`, `unknown` or `warn`.
- `content_scan.status` is `errored`.

Two cautions apply. A `warn` is either a warning or a failed scan that someone allowed in claude.ai, so omit it only if you accept every failed scan allowed there. An `errored` scan has no `assessment`, which is why it needs a separate test on `status`. A `null` `reason` on such a scan stays while the compliance configuration that prevented the scan is in place, so that plugin is flagged on every run.